To keep a global user from receiving a US-centric template, the model policies behind a draft AI policy are chosen according to where the organization is regulated. Claude is directed to read `## Regulatory footprint` in the practice profile (the file describing the team) and run web searches for the latest published model AI policies ahead of drafting. An empty footprint, or one marked `[PLACEHOLDER]`, triggers a question instead: "What jurisdiction(s) does your organization operate in?" These rules come from the policy-starter skill in the ai-governance-legal plugin, published in Anthropic's claude-for-legal GitHub repository.